Halfway through the month, a ticket reseller's agent has spent far more than forecast. The forecast multiplied the toolset overhead by the number of requests and stopped there, yet Claude views the screen and reads the page at nearly every step of a concert site.

With the computer use and browser use tools on Claude Platform, the definition overhead is only the fixed part. Screenshot and zoom images returned in tool results consume tokens as well, and they are billed as image input. Other results sent back to Claude also count. In computer use these are tool execution results. In browser use they are text results such as accessibility trees, page text, and console or network entries. The reseller's forecast needs a line for these images and text results in addition to the roughly 6,600 tokens for `browser_toolset_20260801`.